**AWS service hosts for a Claude Tag role connection**

AWS service hosts are the addresses Claude will call after signing in to your IAM role through a Claude Tag AWS role connection. Know which hosts you need before you connect the role. For Amazon S3 in a single region, for instance, the hosts are the plain regional address and its wildcard form:

```
s3.us-west-2.amazonaws.com
*.s3.us-west-2.amazonaws.com
```